The "Backend engineer" example in the Python SDK creates a Claude Managed Agents (beta) agent on `claude-sonnet-5` with `claude-opus-5-6` as its advisor, a model it consults for guidance:

```python
agent = client.beta.agents.create(
    name="Backend engineer",
    model="claude-sonnet-5",
    system="You implement backend features end to end. Consult the advisor before major backend design decisions.",
    multiagent={
        "type": "multiagent_20261001",
        "advisor": {"type": "enabled", "model": "claude-opus-5-6"},
    },
)
```

Only `advisor` is set, so `subagents` and `workflows` remain enabled, and the agent can also delegate to inline agents and start workflow runs. Setting both to `{"type": "disabled"}` prevents that. Amazon Bedrock supports neither this type nor advisors.